**The None setting in the OAuth menu**

**None** is the **OAuth** menu value to leave in place for a Claude Desktop managed MCP server in two situations: the server needs no sign-in, or it authenticates with request headers. The menu appears on each remote entry under **Managed MCP servers** on the **Connectors** page of the Enterprise Admin Console. Its other options are **Auto-register (dynamic client registration)**, **Bring your own client**, and **Anthropic-hosted client identity (requires Claude.ai sign-in)**.